**Why a domain removal can precede an add for the same name**

If an organization adds a domain name again after failing to prove control of it in the time allowed, the name is removed and added anew. The Compliance API's activity feed (`GET /v1/compliance/activities`) then shows `claude_directory_domain_removed` followed just after by `claude_directory_domain_added` for that name. Ordinary additions and removals use the same two types, and a check of whether the organization controls the name is `claude_directory_domain_checked`. All three concern names the organization intends to prove it controls, which are distinct from its email domains.